Drone survey reports are the product of a two-person mapping firm. Its agent spends most turns on routine formatting but needs a sound plan for each site, so the founders want a cheap model that can ask a smarter one. Their code may later move to AWS or Google Cloud, and they don't want to rely on something that stays behind.

The advisor tool fits: a faster executor model consults a higher-intelligence advisor model mid-generation, then carries on with the task. It can be used in three places: the Claude API, Claude Platform on AWS, and Claude Models on Google Cloud (Anthropic managed).

Two limits matter before committing. The tool is in beta on all three, and Messages API requests need the header `advisor-tool-2026-03-01`. It also covers select models only, and the lists vary by platform; AWS, for example, has no Claude Mythos models.